An IT director at a law firm is drafting a briefing for the partners on Claude's legal tools. One partner has asked which administrative and security features come with them, and whether those features apply to only some of the tools.

The answer in Anthropic's guide "Claude for the legal industry" is that they apply to everything. The guide says of the Claude ecosystem for legal, meaning its connectors, plugins, partner MCP apps, and pre-built agent roles, that "all of it runs on the enterprise controls regulated organizations require." It lists five of these controls as included: SSO (single sign-on), SCIM, audit logs, custom data retention, and ISO/IEC 42001:2023 certification. The director can copy those five items into the briefing, present them as Anthropic's statement, and note that the word "including" introduces them as examples.